# Questions from former users of the Claude Science desktop app

**Is the desktop app still available?**
No. The standalone Claude Science desktop app has closed. You now turn Claude Science on in Claude, and you can add your earlier work at claude.ai/move-claude-science.

**Can I share a chat that I brought over?**
Not with the **Share** control at the top of the chat. That control creates a view-only snapshot, but chats added from the desktop app can't be shared that way.

**What about a project that I brought over?**
Those can be shared like any other project, which on Team and Enterprise plans means opening the project and selecting **Share**. Look through the project's files before you do, because teammates will be able to see them. The files include the titles, code, and outputs of your chats, along with any chats or project memories that arrived as files.

**Where did my Specialists go?**
Specialists added from the desktop app come over as plugins. In Claude, a plugin is a bundle that can hold several skills and the connectors they use.

**Can my lab use one of my Specialists?**
Yes, on a Team or Enterprise plan. You share it as you would any plugin, and plugins are shared the same way as skills. Go to your plugins at claude.ai/customize/plugins/yours, open the plugin's menu, select **Share**, and add your teammates.